Staff at a hybrid accounting office keep asking Leila, the facilities coordinator, which desks are booked and where they are on the floor. She asks a contractor to build a display that reads this from Zoom without editing any bookings.

The contractor looks at `workspace:read`, one of Zoom's classic OAuth scopes (the named permissions an app requests), described as "View workspace reservation information". The reference in the partner-built Zoom plugin for Claude associates it with seven APIs: List workspaces, Get a workspace's reservations, Get a workspace reservation by reservationId, Get a desk assignment, Get a location's hot desk usage, List workspace additional information with time range, and Get a workspace location floor map.

For Leila's display, the reservation and desk assignment calls supply the bookings, and the floor map call supplies the layout.